Deciding which litigation matter comes first remains the user's job, and keeping the system of record remains the job of a real matter management system. A working-memory rollup that only brings up what needs attention does neither, and that is how `/portfolio-status` describes itself. The skill, part of the litigation-legal plugin in Anthropic's claude-for-legal repository, lists making decisions and replacing such a system among the things it does not do.